**Format of `fallbackModel`**

Claude Code's `fallbackModel` setting lists backup models for when the primary model is overloaded or unavailable. It is an array of model aliases or IDs, and the entry `"default"` expands to the default model. The key may go in user, project, local or managed settings and is unset by default. The `--fallback-model` flag takes precedence over it for one session. This example tries Sonnet 5, then Haiku 5.5:

```json
{
  "fallbackModel": ["claude-sonnet-5", "claude-haiku-5-5"]
}
```